Picture an MCP tool that fails and prints the agent's signed identity token in its error message. A self-hosted Claude Managed Agents server, which withholds that token from the model and from the shell and file tool worker under either `auth` or `agent_token_header`, swaps the echo for `[agent token removed]`. The protection has two gaps. If the tool result holds the token in pieces or in another encoding, the model reads it, and so can every reader of the session's events, including the worker. If it holds a vault secret, even plainly echoed, nothing is removed.